**To fix a slow workflow with the Operations plugin for Claude, I'd go to process-doc, correct?**

The skill aimed at that problem is `process-optimization`, not `process-doc`. In the Operations plugin, `process-optimization` analyzes and improves business processes, while `process-doc` documents a process with flowcharts, RACI, and SOPs. The trigger phrases listed for `process-optimization`, the wording that calls on the skill, read like everyday complaints and questions about inefficiency: "this process is slow", "how can we improve", "streamline this workflow", "too many steps", and "bottleneck". A slow workflow matches the first of those phrases directly.